**Handoff checklist for the team that owns the outbound proxy or model gateway**

Send this list to whoever maintains the path between a self-hosted Claude Managed Agents server and its inference provider. The first three items apply to upgrades from release 0.16.0 or earlier, where each condition can make the new release's model calls fail. The last item covers a difference between 0.18.0 and 0.20.0.

- [ ] **Does the proxy insert `cache_control` into model calls?** Disable that behavior on the proxy.
- [ ] **Does the proxy filter requests to the Claude API?** Permit both the `anthropic-beta` header and the `thinking.block_binding` field. If either can't be permitted, tell the server operator, who then needs to turn off earlier thinking.
- [ ] **Does an `anthropic-messages` model gateway refuse web tools?** Tell the server operator, who must remove every `web_tools` setting. That removal has two consequences. An agent that names a web tool and leaves it on is refused by the server, and any other agent loses the web tools without seeing an error.
- [ ] **Does the gateway reject unknown headers?** If the server exports traces, release 0.20.0 forwards a caller's `tracestate` header together with `traceparent`. Allow `tracestate`, and pass the same request to the owners of any MCP server that rejects unknown headers.

The `cache_control` and `tracestate` items are handled on the proxy, gateway, or MCP server. The web tools item is handled in the server's settings. The filtering item can go either way, depending on whether the proxy can allow the header and the field.